# Case Walkthrough: A Person Missing from the Claude Compliance API User List

An analyst follows the typical eDiscovery (electronic discovery) flow in the Claude Compliance API. The flow lists users for one or more organizations, filters them against the company's own external records, and passes the surviving `user_...` IDs into chat and project queries. The external records name twelve people, and the List organization users endpoint returns only eleven of them.

**Why the twelfth is absent.** That person was removed from the organization. The endpoint shows a user only while the membership is active, and removal drops the user from the list immediately.

**What remains available.** The person's historical activity can still be queried through the Activity Feed for the full retention window, indexed by the same `user_...` ID as before. An export saved while the person was still a member supplies the ID, and the analyst passes it to the feed's `actor_ids[]` filter.

**How the IDs are used elsewhere.** IDs from the user list also fit the `user_ids[]` filter on chat and message retrieval and on the remote session list. The local session list offers no user filter, so the analyst reads `user.id` on each session object to attribute it.

**A different question: a missing organization.** Had a whole organization disappeared, the evidence would come from comparing periodic passes over `/v1/compliance/organizations`, each followed through every `next_page` token. The Activity Feed records such changes under `org_deletion_requested`, `org_deleted_via_bulk`, `org_parent_join_proposal_created`, and `org_join_proposal_decided`.